A restaurant owner planning a second location wants to gather data from several places at once: Yelp, Google Maps, Instagram and TikTok. She wonders whether a single tool reaches all four.

The Apify plugin for Claude contains a skill called `apify-ultimate-scraper`. Its listing describes it as a "Universal AI-powered web scraper for any platform". The platforms that the listing names as sources of data include Instagram, Facebook, TikTok, YouTube, LinkedIn, X/Twitter, Google Maps, Google Search, Google Trends, Reddit, Airbnb and Yelp.

All four of the owner's platforms appear among those names, so this one skill covers her plan according to the listing. If she later wants data from Google Trends, Reddit or Airbnb, those are named too. The description "for any platform" is the listing's own claim about the skill.